Choosing a host machine and checking that scientists can reach it from a browser are, for most research organizations, the main tasks at the start of a Claude Science rollout. Setting up cloud tenancy is not the focus. The reason is that the software runs locally as a daemon (a background process), so it has to sit beside the right data and compute. Anthropic's Claude Science adoption roadmap calls this first stage the foundation phase.